**Creating a Claude API user profile in Python**

A user profile is a record that lets Anthropic tell one end customer's Claude API traffic apart from the rest of your organization's traffic. Each profile has an opaque ID that begins with `uprof_`. With the Anthropic Python SDK, a profile for a company that buys API access from you is created like this:

```python
client = anthropic.Anthropic()

profile = client.user_profiles.create(
    access_type="passthrough",
    external_user_details={"reference_id": "cust-8f2a1c", "country": "US"},
)

print(profile.id)
```

The value `passthrough` marks a company buying API access. An end customer who uses your product gets an `application` profile, which you request by omitting `access_type`.

Three fields in the response belong to Anthropic and stay out of your request. `programs` reports the end customer's status in each Anthropic program that the API covers; its `cyber` entry is for the Cyber Verification Program, and attribution makes no use of the field. `enforcement_status`, with a value such as `"unrestricted"`, and `enforcement_actions` describe any restriction or ban that Anthropic has open on the profile.

Once the call returns, write `profile.id` to your customer record. Every instance of your service should read the ID from that record, and no instance should create a profile of its own for the same customer.

There is no ceiling on how many user profiles an organization holds. The pace of creation is limited, however: past the rate limit, the API answers with a `429` error carrying a `retry-after` header. If you plan to register an existing customer base in bulk, contact your Anthropic account team first, because they can raise the limit for it.